**How long do earlier turns stay available to a session?**

Earlier turns of an agent conversation remain in place for as long as the session exists, and deleting the session is what ends that retention. This is how conversation history works in Claude Managed Agents, which is in beta. Consider a session resumed more than 30 days after its sandbox was created: it starts from a fresh sandbox, yet its conversation history is still there, provided you haven't deleted the session.